Hana administers internal tooling at a design agency. Her team keeps custom shortcuts and tone definitions as files in the project, and she has just wrapped that project in a Python script using the Claude Agent SDK. The script points `cwd` at the right folder, yet none of those files seem to have any effect.

The cause is a missing option. The Claude Cookbook's chief of staff agent notebook, published September 12, 2025, reported that the SDK did not load filesystem-based settings unless `setting_sources` in `ClaudeAgentOptions` included `"project"`. It named output styles (audience-specific writing definitions in `.claude/output-styles/`) and slash commands as examples, and said the requirement applied to all filesystem-based settings. Hana adds the parameter next to `cwd`:

```python
ClaudeAgentOptions(
    model="claude-opus-5-5",
    cwd="chief_of_staff_agent",
    setting_sources=["project"],
)
```

She substitutes her own project folder for the cookbook's.